The command `str_replace`, one of four in Claude's text editor tool (`str_replace_based_edit_tool`, type `text_editor_20250728` for Claude 4 and later models), carries an `old_str` and a `new_str`. The `old_str` value must match text in the file exactly. Because the text editor is a client-side tool that runs in your environment, enforcing this falls to your application: confirm that the old text appears in exactly one place, and send Claude an appropriate error message whenever it does not.